How can a developer make sure a prompt cache invalidation buys a meaningful amount of context space? On the Claude API, removing old tool results invalidates cached prefixes and brings cache write costs, so the answer is to require a minimum token count per clearing. In the beta context editing feature (header `context-management-2025-06-27`), the `clear_tool_uses_20250919` strategy accepts that minimum through `clear_at_least`. A 5,000-token minimum is written as:

```python
"clear_at_least": {"type": "input_tokens", "value": 5000}
```